**`stop_reason: "end_turn"` after a tool result**

`"end_turn"` is the `stop_reason` on the second response of a single-tool, single-turn exchange with the Claude API. In Anthropic's `claude-opus-5-6` calendar example, Claude has by then received the `tool_result` block and writes a final natural-language answer for the user. With `followup` as that second response in the Anthropic Python SDK:

```python
print(f"stop_reason: {followup.stop_reason}")
final_text = next(block for block in followup.content if block.type == "text")
print(final_text.text)
```